**`model` and `scan-timeout-secs` in scan-plugins**

The `model` input of the `scan-plugins` action in anthropics/claude-plugins-community sets the model that reviews each plugin, and it defaults to `claude-opus-4-8`. The `scan-timeout-secs` input defaults to `300`. That timeout applies to each request, not to the plugin as a whole, and a large plugin takes several requests to review.